**Seeing when an organization's limit on members was raised or lowered**

Two numbers tell the story of a change to the members limit: `previous_value` holds the limit just before the edit and `current_value` holds it just after. Either may be null or missing, so check both before comparing them. In the Compliance API activity feed (`GET /v1/compliance/activities`), the pair is found among the `updates` of a `claude_organization_settings_updated` activity, in the entry whose `type` is `members_limit`.